**Updating an agent in Claude Managed Agents: is `version` required in the request body?**

No. On `POST /v1/agents/{id}`, `version` is an optional field, and it decides how the update treats concurrent changes.

- **Send it** to get optimistic concurrency, meaning the update goes through only if the number you send is still the agent's current version. The value has to be 1 or higher.
- **Leave it out** and the update is applied unconditionally, whatever has changed since you last read the agent.

Sending `version` is the recommended default. It suits interactive callers, such as a person editing an agent's prompt through an internal admin tool, where somebody else may have modified the same agent in the meantime.